Claude Sonnet 4.6, an Anthropic model, was the subject of a claude.com changelog entry dated November 24, 2026 and labeled "Deprecated". Anthropic announced there that the model would leave the model selector on December 8, 2026. The removal applied to chat and Claude Cowork on Free, Pro, Max, and Ultra plans, including in Claude Desktop and Claude Mobile. Anthropic stated that Claude Code, Team and Enterprise plans, and the Claude API were not part of the change.